To tell whether a Claude Code turn was interrupted from the session's own terminal or by an app or service like an Agent SDK program, look for `terminal` or `client` respectively. Those are the two values of `via`, a field that `Interrupt` hooks may receive. It is optional, so a script should handle its absence. An `Esc` press during Claude's response arrives as `"source": "user"`, `"reason": "stop"`, `"via": "terminal"`. The `Interrupt` event needs Claude Code v2.1.335 or later.